`claude_artifact_sharing_updated` is the Compliance API activity type that records an update to an artifact's sharing settings. Returned by GET `/v1/compliance/activities` on the Claude API, it includes `claude_artifact_id` for the artifact, `claude_artifact_version_id` for the artifact version, and an `audience` array. That array holds the artifact's own sharing audience as it stands after the change.